**Q: My tool definitions haven't changed, but they come out of a registry in no fixed order. Surely Claude's prompt cache doesn't care about ordering?**

It does. The Claude API renders `tools` first, at position 0, ahead of `system` and `messages`, and the cache key comes from the exact bytes of the prefix. Reordering tools mid-conversation therefore invalidates the entire cache, exactly as adding or removing a tool does.

Serialize the list deterministically by sorting on name. In Python:

```python
tools = sorted(tools, key=lambda t: t["name"])
```

Hold the set itself constant for the whole conversation, too. The model deserves the same treatment: caches are model-scoped, so switching to another Claude model partway through loses the cache even when the prompt is identical.